A platform engineer has two needs for an agent that runs in the cloud. It should follow his team's written procedure, and it should fetch data that exists only on his laptop.

Anthropic's "Ship Your First Managed Agent" workshop covers each with a different Claude Managed Agents feature. The procedure belongs in a skill, a folder of instructions the agent loads on demand, published as versions. The workshop's `skills/` directory has two: `incident-triage-runbook` and `postmortem-report`. Editing a skill's folder publishes a new version.

The laptop data is reached with custom tools, through which the agent in the cloud calls functions on the user's laptop over the event stream. In the workshop they return the contents of `metrics.json`, `deploys.json` and `diffs/`, and the dashboard marks those calls `local`.